A legal operations manager at a manufacturer is documenting her team's tools. Her attorneys use one short command to review employee leave deadlines, and she wants to record what that command sets in motion.

The command is `/employment-legal:leave-tracker`, a skill in the `employment-legal` plugin from Anthropic's GitHub repository anthropics/claude-for-legal. Its first instruction to Claude reads: "Load the `leave-tracker` agent and run the full workflow." The skill and the agent share a name, so her notes should separate them. The skill is what the attorney invokes, and the agent is what Claude is told to load, with its workflow run in full.

The skill also tells Claude to alert only on leaves requiring action and to summarize clean leaves in one line each.